While tidying a legacy project's build settings, a maintainer finds a short platform symbol among the compiler definitions and asks whether it can be deleted. The project embeds Zoom meetings in a Windows app.

The symbol is `WIN32`, and the Zoom plugin's build-errors guide, in Anthropic's knowledge-work-plugins repository, calls it a required definition for correct behavior of Zoom Windows SDK interfaces. The SDK wraps platform-specific methods in `#if defined(WIN32)`, so they are compiled in only when the symbol is set. One example is this `IMeetingServiceEvent` method:

```cpp
#if defined(WIN32)
void onAppSignalPanelUpdated(IMeetingAppSignalHandler* pHandler) override;
#endif
```

Without `WIN32`, the guide warns, an app will miss required methods or have methods that don't exist in the interface. The maintainer should keep it defined in the project settings.